**What's the fastest way to have a user check the sandbox in a single SSH session?**

Use `/status`, which needs Claude Desktop 2.31226.0 or later for this check. Have the user open the SSH session, wait until Claude has finished replying, and enter this in the message box:

```
/status
```

The **Session info** card appears, and if your policy includes the sandbox, its **Sandbox** row shows the state. If the row is missing, the user should send a message and enter `/status` again after Claude's reply. In Claude Desktop 20.24353.0 or later, there is no such row on a host whose Claude Code managed settings turn the sandbox off.